**Worked example: lowering latency while quality holds**

A team runs a document summarizer built on the Claude API. Its eval, a fixed set of scored test cases, shows that summary quality is good enough, but responses are slower than the team wants. This is a normal target for hill-climbing, the practice of iteratively improving an app against a fixed eval. Raising the quality score is the usual aim, and cutting cost or latency with quality held steady is just as frequent.

The team first records its starting point on a test set, a group of cases that it will not tune on.

In round one, the team runs the eval and reads the failures. It opens the real transcripts of the runs and does not rely on the averages, since summary statistics encourage guessing from patterns while transcripts show what happened. It then edits the codebase and runs the eval again. The log entry for the round states what was changed and what moved afterwards.

Later rounds repeat that cycle of running, reading, changing and rerunning. One edit speeds up responses and leaves quality level. Another speeds them up but lowers quality, and the log preserves that finding, so the team knows which change caused which effect and has a clean history of its attempts.

The loop ends when the numbers stop moving or the budget runs out. For its final report, the team compares test-set results with the starting point. That delta is the outcome of the work. The improvements seen on cases that the team read while iterating describe only how it got there.